Before sending a recorded product walkthrough to new staff, a training coordinator at a furniture retailer wants Claude to review the file. He has added the LetMeWatch plugin from the Claude marketplace and wonders which part of it handles such a request, and whether his walkthrough qualifies.

The relevant part is the plugin's skill, named letmewatch. It analyzes video files by extracting key frames (still images pulled from the video) with scene detection. The skill's description states when it applies: "Use when the user wants you to watch, review, or analyze a video file (screen recordings, bug reports, tutorials, demos)." The "you" in that sentence is Claude. A request to review a walkthrough matches the description on both counts, since "review" is one of the three listed verbs and tutorials and demos are among the four listed kinds of video file.